**To switch orchestration on and off, do I need two versions of the fan-out tool, one cautious and one eager?**

One definition covers both states. In Anthropic's Python orchestration mode example for the Claude API, the `Workflow` tool's description holds two rules side by side. The default is opt-in: the tool is to be used only when the user explicitly asks for a workflow or a system message confirms orchestration mode. The second rule, standing consent, makes that opt-in continuous for as long as a system message confirms the mode is on.

Mid-conversation system messages, on the models and platforms that support them, select which rule applies. Once a system message announces the mode is off, the description says to "revert to the opt-in rule above."